**Worked example: moving from mixed to defense-only**

Suppose a lawyer uses the litigation-legal plugin from Anthropic's claude-for-legal repository and has stopped taking plaintiff work. Their practice profile records a practice role (in-house counsel, outside counsel, solo or clinic) and, separately, a side: plaintiff, defense or mixed, with any nuance such as class action defense, regulatory enforcement defense or commercial plaintiff. They type `/litigation-legal:customize` and pick side.

1. Claude shows the existing value, mixed.
2. It asks for the new one, and the lawyer chooses defense-only.
3. It describes the downstream effect in the skill's wording: "`/matter-intake` will stop asking the plaintiff-side questions. `/demand-draft` will still work for defense-side pre-suit demands but the starting frame will be different."
4. The lawyer confirms.
5. Claude writes the value to the config.

Had the lawyer gone the other way, to plaintiff-only, while the outside counsel (OC) roster stayed defense-only, the skill would have Claude flag that tension as an internal inconsistency. The same check covers a portfolio described as "high volume" when no matter workspaces are configured.

The lawyer next wants stricter triage. Because the skill takes one change at a time and does not re-ask the whole setup interview, this is a separate edit, made under risk calibration. That group defines high, medium and low risk for inbound demands, subpoenas and new matters, and it holds the escalation triggers. Tightening the high-risk threshold brings the explanation that more inbound demands and subpoenas will route through `/matter-briefing` and `/oc-status`.

A third edit might add a standing outside counsel firm for IP matters, after which `/oc-status` includes that firm in its weekly sweeps for IP-tagged matters.